How often was a tool called, how many calls failed, and what was the median duration? For a Claude Managed Agents (beta) session, the Claude Console's session viewer answers these questions for the tools configured on the session's agents. You can pick a tool, view its calls and go to a particular call in the session transcript. All of this is on the Tools tab of the Inspector side panel.